**Q: We run Claude Code with nonessential traffic disabled. I assumed that rules out listing our gateway's models in the `/model` picker. Also, can entries say something better than "From gateway"?**

Both points were addressed in Claude Code 2.1.257 (September 1, 2026). Gateway model discovery, which adds models discovered on your gateway to the `/model` picker, is enabled with:

```
CLAUDE_CODE_ENABLE_GATEWAY_MODEL_DISCOVERY=1
```

That release made discovery run even when `CLAUDE_CODE_DISABLE_NONESSENTIAL_TRAFFIC` is set, the reason being that it queries only your own gateway.

For labels, the release added support for a `description` supplied by the gateway on discovered entries. An entry that arrives without a `description` continues to read "From gateway".